**Can I send just one figure from Claude Science instead of the whole conversation?**

Yes. Claude Science lets you share a link to a single result, such as a figure, table, or protein structure, without sharing the chat it came from. On a computer, open the result in your chat, select **Share** above it, and choose who can see it.

Some results don't have a **Share** button. These include SVG figures and, on individual plans, PDFs made with LaTeX, so a missing button on one of those is expected.

The link shows a copy of the version you shared. If the result is a notebook file, its code goes along with it, so check for keys and passwords first.